Test or mock user IDs let an eval runner send its cases to the real production API or endpoint of a Claude-powered app. The requests travel the real code path, so the eval measures the code that production uses. Because the traffic is attributed to a test account, it stays isolated and is easy to clean up afterwards. In the claude-api skill's build-eval workflow this is one of three invocation options, and it is chosen when it is the closest to production that can still be run safely N times in a row.